**Handling unfamiliar result values for security controls**

A program that tallies an organization's security controls from `GET /v1/compliance/organizations/{organization_id}/security_posture` in the Claude Compliance API can run into values that it has never seen, because the sets can grow. Two rules cover this. When the reason given for a result is unfamiliar, fall back on the coarser result field, whose listed values are `passed`, `failed`, `not_attested` and `descriptive`. When that coarser value is itself unfamiliar, treat the control as not Passed. The fallback works because one reason always leads to one result. The reason is the `status` field, and the result is `rating`.